Optimized is the highest of four levels in the example maturity model from Anthropic's code modernization playbook. In the playbook's description of this level, AI agents proactively scan systems and generate modernization proposals that include ROI (return on investment) analysis. The same description has Claude reading legacy code, understanding its intent and automatically creating cloud-native microservices with full test coverage. No particular Claude model version is named for this example.